**Where does `system.message` text end up?**

*I expected that sending a `system.message` to my Claude Managed Agents session would swap out the prompt I configured on the agent. The original instructions still seem to be in place. Bug?*

That's the designed behavior. The server takes the event's content and appends it to the session's system context as a `role: "system"` turn. The top-level system prompt is not replaced.

That top-level prompt comes from a different place: the `system` field on the agent definition. In the C# and Go SDKs the field is `System`, and in Ruby it is `system_`. A `system.message` adds guidance on top of it for the accompanying turn and later turns. The event works only when the agent's primary model supports mid-conversation system messages, and Managed Agents is in beta.